**Deployment patterns for a self-hosted Claude Managed Agents worker? And what happens to a session if nothing is listening?**

You can run an always-on worker, or you can trigger workers from webhooks. In both patterns the worker does the same job: it's a process on your infrastructure that serves a `self_hosted` environment, which acts as a work queue. Anthropic enqueues each new session as a work item, and a worker claims it, runs the tool calls locally, and posts results back.

If no worker is connected, the session doesn't fail. It stays queued in the environment until a worker claims it. For a first test, a single always-on worker started with the `ant` CLI is the quickstart setup on the Claude API. Self-hosted sandboxes are in beta on every model.